A bootcamp instructor's notebook is a long run of code cells that simply stops after the last result. He asks what a reviewer of Anthropic's Claude Cookbooks would want changed. The checklist in the cookbook-audit skill, from the anthropics/claude-cookbooks repository, covers both the body and the ending.

Sections should progress logically, be broken up with headers, and each teach through demonstration. Explanatory text goes before code blocks, and an account of what was learned comes after them. The conclusion has four jobs: map back to the learning objectives, summarize what was accomplished, suggest ways to apply the lessons to the user's context, and point to next steps or related resources. The skill calls this pairing of upfront objectives and a matching conclusion a learning contract, and refers to Section 4 of `style_guide.md` for conclusions.